**Are Claude model IDs on Amazon Bedrock written any differently? And how do I choose one in a GitLab pipeline?**

Claude model IDs for Amazon Bedrock include region-specific prefixes. One example is:

```text
us.anthropic.claude-sonnet-4-6
```

In Claude Code GitLab CI/CD, which is currently in beta, you pass the desired model through your job configuration or through the prompt, if your workflow supports it. Whichever model you choose, your AWS account needs Amazon Bedrock access to it. Enabling Amazon Bedrock and requesting access to your target Claude models is the first step of the AWS setup for this integration.